Tomasz, a platform engineer, is writing a script that configures Claude in his company's Slack channels, and he needs a credential for it.

The script will call the Claude Tag API, which is in beta for organizations on a Claude Enterprise plan. Tomasz can't create its key himself unless he is the organization's primary owner, because only that person can. The primary owner opens **Organization settings > API** in claude.ai, creates the key, and gives it two scopes: `read:claude_tag` and `write:claude_tag`. Tomasz then saves it in the `ANTHROPIC_API_KEY` environment variable.

He shouldn't pass the key around the team. The `write:claude_tag` scope reaches beyond channel settings: a key that carries it can also change credentials and network access, and it can delete a channel's data. The number of people who hold such a key should stay limited.